**New to this plugin. What do I actually get back from the breakdown-diagnosis skill?**

The breakdown-diagnosis skill in Anthropic's Claude for Manufacturing plugin lists eight outputs:

- Ranked candidate causes, each with evidence, what to check first, expected fix and repair path.
- The prior work orders and close-out notes cited behind each candidate.
- A sensor observation summary, including when the data showed nothing.
- A figures block showing counts, durations, ratios and absences.
- A preventive maintenance (PM) plan adjustment proposal for the planner.
- A downtime record.
- A bad actor ranking across all assets, in batch mode.
- The maintenance section of the Operations command-center page, produced as an artifact that you place.